**The `anthropic.com/role=sandbox` selector**

`anthropic.com/role=sandbox` selects the sandbox pods of self-hosted Claude Managed Agents on Kubernetes. This command lists them with their nodes:

```bash
kubectl -n cma get pods -l anthropic.com/role=sandbox -o wide
```

For each pod shown as `Terminating`, print its session ID, using that pod's name:

```bash
kubectl -n cma logs cma-sandbox-x7k2p -c fetch | grep "assigned session"
```

Add `--previous` after `fetch` if there's no output. A pod that has no ID even then should be treated as your session's.